A coding assistant whose sessions run for hundreds of turns will hit the same wall again and again, since every user message and assistant response accumulates in the context window. If that pattern describes your Claude API application and it runs on Claude Mythos Preview or on a Claude 4.6 or later model, a beta feature is meant for this case. It is called server-side compaction.